**`$.ui.toast` options and `wait` on `$.ui.open`**

`$.ui.toast` gained the options `place`, `key` and `priority` in Claude Code 2.1.333 (November 30, 2026), so that a mod (plugin code extending Claude Code) could keep, replace and remove one line on the notification bar. `$.ui.open` gained `wait` in the same release. With it, the call resolves when the pane closes, carrying the `value` passed to `$.ui.close`.